**Questions and answers: testing assumptions in the dcf-model skill**

*What does the skill do to show how a valuation responds to its inputs?*
The dcf-model skill, found in the model-builder agent plugin of Anthropic's anthropics/financial-services repository, has Claude build three sensitivity tables at the bottom of the DCF sheet.

*What does each table reveal?*
WACC vs Terminal Growth shows how enterprise value reacts to the discount rate (WACC, the weighted average cost of capital) and to perpetuity growth. Revenue Growth vs EBIT Margin shows the impact of top-line growth and operating leverage. Beta vs Risk-Free Rate shows sensitivity to the components of the cost of equity.

*How are WACC and terminal growth linked?*
Under the skill's preferred perpetuity growth method, terminal value equals terminal free cash flow divided by WACC minus the terminal growth rate. Growth must stay below WACC, or the value is infinite.

*How does a user switch between bear, base and bull cases?*
A selector cell such as B6 takes 1 for Bear, 2 for Base or 3 for Bull. A consolidation column reads it with INDEX or OFFSET, and the projection formulas reference that column. The recommended pattern is:

```
=INDEX(B10:D10, 1, $B$6)
```

*Why not use IF statements instead?*
The skill rejects this pattern when it is scattered throughout a model:

```
=IF($B$6=1,[Bear block cell],IF($B$6=2,[Base block cell],[Bull block cell]))
```

Its reason is that a consolidation column keeps the logic in one place and makes the model easier to audit.